**Zero cost or no result at the end of a call**

A Claude Agent SDK call that clearly did work but finishes with cost fields at zero, or with no final result message, fits the pattern of a Claude Code process crash. Zeros in `usage`, `total_cost_usd`, and `modelUsage` do not mean that nothing was consumed. Totals have to be rebuilt from earlier data, namely a previous turn's result or the assistant messages received before the process died. When a final result does arrive in this situation, its subtype is `error_during_execution`.